**Q: A colleague told me the Amazon Selling Partner plugin for Claude only has skills, with no shortcuts you can type yourself. Is that so?**

Your colleague is mistaken. Besides its skills, the plugin includes three slash commands, which are commands that begin with a forward slash:

```
/sp-fix-listing
/sp-sales-drop
/sp-stockout-check
```

The first finds suppressed or inactive listings and fixes them with your approval. The second diagnoses why your Amazon sales dropped and gives safe next steps. The third checks your FBA (Fulfillment by Amazon) inventory for stockout risk and offers restock or price options, with your approval. The plugin connects an Amazon Seller Central account to Claude and is currently in beta.